Split mode is one of two ways to arrange media connections in Zoom RTMS, the other being Unified mode. In Split mode the app opens one connection per media type. The RTMS connection reference in the Zoom plugin, from Anthropic's knowledge-work-plugins repository, lists it as best for most use cases and notes that the RTMS media server supports multiple connections carrying different media types.